Zoom RTMS labels each kind of media data sent from its media server with its own message type. Audio Data is msg_type 14, Video Data is 15, Screen Share Data is 16, Transcript Data is 17 and Chat Data is 18. All five travel from the media server to the client over the media WebSocket, the data plane of the connection. The numbering appears in the RTMS reference of the Zoom plugin in anthropics/knowledge-work-plugins.